**I'm building a lookup table from `cagt_` IDs to Slack channels. Which Claude Tag API endpoint returns that mapping?**

None does. The agent ID, prefixed `cagt_`, is how Activity Feed events identify a Claude Tag channel or workspace, and no Claude Tag API response includes it. Build your table from the feed's `ccr_agent_slack_binding_created` events instead. Each one holds:

* `agent_id`, the `cagt_` ID
* `slack_team_id` and `slack_channel_id`, Slack's own IDs

For a workspace, `slack_channel_id` is empty. The table can have holes, since the match works only where the feed recorded a binding event. The Claude Tag API is a beta limited to Claude Enterprise organizations.